A voice tutor for amateur radio exams picks an avatar from the very first streamed event. On the third turn of one session the avatar was the backup model's from the start, with no handover marker, and the tutor's tuned top-level options seemed not to describe the call.

That turn was served by sticky routing, the part of Claude API server-side fallback (beta header `server-side-fallback-2026-07-01`) that sends later requests of a conversation straight to the fallback model that answered. The routing applies before the stream opens, so `message_start` names the fallback model, and the turn has no `fallback` block. The settings that apply are those of that model's entry in `fallbacks`, so the entry deserves tuning for many turns rather than one rescue. Since the routing is best effort, a later `message_start` may name the requested model again.